# Troubleshooting: a plugin or MCP server from org-plugins is missing in Claude Desktop

**Applies to:** Claude Desktop on 3P, for plugins copied into the system-wide `org-plugins/` directory.

**First step.** The **MCP servers** section of the Claude Desktop diagnostic report explains why a directory plugin, or a server declared in its `.mcp.json`, is missing. Read it before changing files, then compare with the causes below.

**The whole plugin is absent.** Look for the manifest, `.claude-plugin/plugin.json`. Claude Desktop ignores a folder that lacks it. The one exception is a folder with a top-level `SKILL.md` whose frontmatter declares `agents` or `mcpServers`. If you meant to ship just one skill, move it to `skills/<name>/SKILL.md` inside a plugin that has a `plugin.json`.

**A remote server doesn't work.** Confirm that the entry uses the key `type`, with the value `http` or `sse`; `transport` is the wrong key. Beyond that, only `url`, `headers`, and `oauth` are supported. Check whether `url` redirects elsewhere, since Claude Desktop won't follow a redirect to another address. Replace it with the final address.

**A local server is skipped.** Search the entry for `${user_config.<key>}`. Claude Desktop skips any local entry that references it.

**A bundled `.mcpb` or `.dxt` server doesn't start.** These desktop extension files start from this directory only in Claude Desktop 20.10192.0 or later; older versions start none of them. On a current version, the file still won't start if it requires a setting from the user, such as an API key, or if `plugin.json` points to it by web address. The file belongs in the plugin's folder, referenced by its path from that folder, as in `"mcpServers": "./internal-search.mcpb"`.